An in-house deal lawyer hears on Monday that an acquisition is going ahead. She already told her assistant how her company approaches deals, and she wants to add the particulars of this one without repeating all of that.

The cold-start-interview skill in the corporate-legal plugin, part of Anthropic's claude-for-legal repository, has a flag for the start of a live deal:

```
/corporate-legal:cold-start-interview --new-deal
```

It runs a lighter interview focused only on deal-specific context, such as the deal code name and the side her company is on. The house approach, meaning the standing positions captured during the first setup, stays as it is in the plugin config.

The flag applies to the M&A module only. M&A is one of the plugin's four practice-area modules, alongside Board & Secretary, Public Company and Entity Management.